**Once Scriptivox has transcribed my team meeting, I assume Claude can turn it into proper minutes showing who has to do what by when. Is that right?**

Yes. After the Scriptivox plugin transcribes a recording, Claude can read the transcript and write minutes with owners and due dates. The Scriptivox listing in the Claude marketplace names two other outputs: show notes with chapters, and captions. The work is split between the two: Scriptivox produces the transcript from the audio or video, and Claude reads that text and writes the document you ask for.